# Migration Guide: Moving a Claude Tool Loop from `is_error` to `status`

A `tool_result` block is how your application answers a tool call in the Claude API. If your loop marks errors with `is_error`, you can express the same outcomes with the `status` field, which async tools also use. Async tools let you answer a slow custom tool call at once and deliver the outcome later.

**Step 1: Map old shapes to new ones.**

| What the block carries today | Equivalent `status` |
| --- | --- |
| Neither `status` nor `is_error` | `completed` |
| `is_error: true` | `failed` |

**Step 2: Replace the field instead of adding to it.** One block may hold `status` or `is_error`, never the two together. The values make no difference, so `is_error: false` beside `status: "completed"` is also disallowed.

**Step 3: Keep your error messages.** A `failed` result inherits the content rule of `is_error: true`: its `content` has to be text, and that text can't be empty.

```json
{
  "type": "tool_result",
  "tool_use_id": "toolu_01",
  "content": "The package name was not found.",
  "status": "failed"
}
```

**Step 4: Don't add the wait tool just for this change.** The wait tool gives Claude a way to wait for a pending result. A call whose first result is `completed` or `failed` has nothing pending and doesn't need it. Those two values are allowed on the first result of any tool that your application runs.

**Step 5: Treat `running` as a separate project.** It is the third value and the only one that leaves a call open to further results. Both `completed` and `failed` close the call, the second one with an error. Sending `running` requires a custom tool, a model that supports async tools, and the wait tool's entry in `tools`.